A wind-farm operator's developer writes help text for a button that discards an uploaded turbine readings file from Claude Enterprise. The draft says "removes every copy", which overstates what the Compliance API's Delete file endpoint does.

Two copies are out of its reach. One lives in a chat's session in the cloud. The other exists when the file was uploaded to a chat with code execution on: that chat keeps its own copy for running code.

To remove the code execution copy, delete each chat that uses the file with Delete chat. For the cloud copy, deleting the chat also deletes the sessions that were started for it, but sessions started by those sessions are left. Both endpoints need the `delete:compliance_user_data` scope, and chat deletion permanently takes the messages with it, so the help text should warn engineers first.